# Comparing the information sources in Common Room's call-prep skill

The call-prep skill, part of the Common Room plugin for Claude, draws on several kinds of information and gives each a distinct job.

**Common Room data** drives the preparation. Through the account-research skill, Claude concentrates on recent product signals, open opportunities or the renewal timeline, key recent events such as funding, an executive change or a new hire, and risk signals such as declining usage, support tickets and churned seats.

**Web search** is secondary and only adds recency. It runs after the Common Room research. The query `"[company name]" news`, limited to the last 14 days, looks for funding, launches, leadership changes, layoffs and partnerships. The query `"[full name]" "[company name]"` looks for an attendee's recent articles, posts, talks or podcasts. Significant items go in the Signal Highlights section of the prep document, and minor ones are noted briefly.

**Call recordings** matter on both sides of the meeting. Beforehand, Gong and call recording activities take priority in the activity history since they show what was said previously, and they are kept regardless of activity origin. Afterwards, logging relies first on the transcript or call analysis from `~~conversation intelligence` (Zoom, Gong) if connected, then on call recording activity in Common Room, then on the seller's notes.

**The calendar** fills gaps before a call. If a `~~calendar` connector is available, it supplies attendees, meeting time and agenda that the user did not provide. It is not enough on its own afterwards: Claude is told never to infer what happened from the calendar entry alone, and to ask for notes when no transcript, recording or notes exist.